**Q: I'm pretty sure I'm still paying for a few services I stopped using. Since Claude in Chrome is going through my email anyway, can it help me track them down?**

It can. While scanning your Gmail inbox, Claude in Chrome can spot receipts and payment confirmations, including ones from services you may have forgotten about. Recurring payment emails show which subscriptions you're paying for, and that is how you find the ones you meant to cancel and didn't.

During an inbox cleanup, add a follow-up such as:

```
While you're in there, can you find any recurring payment emails? I want to see which subscriptions I'm paying for and see if there are some I forgot to cancel.
```